Which model writes more readable summaries? A developer at a furniture importer has one shipment-tracking agent on Claude Fable 5.1 and another on Claude Opus 5.5, and wants to move both to Claude Fable 5.2 without making the reports worse for buyers.

Early testers rated Claude Fable 5.2's writing above Claude Fable 5.1's and similar in clarity to Claude Opus 5.5's. By those ratings, the first agent moves to a model with better-rated writing, and the second moves to one of comparable clarity.

Writing quality doesn't supply missing context, though. After long agentic work, the buyers usually haven't seen the tool calls or files behind a report, so it has to make sense on its own. The system prompt should tell Claude Fable 5.2 to write self-contained messages for an intelligent but low-context reader.